A newsroom runs an archive-tagging job that calls the Claude API over a whole weekend. Its developer wants a credential that lasts two days and enters `172800` seconds. Anthropic rejects the request.

The job authenticates with Workload Identity Federation (WIF), which exchanges a JWT from the newsroom's identity provider for a short-lived Anthropic access token. The field for token lifetime is `token_lifetime_seconds`, an integer between `60` and `86400`, or 1 minute to 24 hours. Its default is `3600`, which is one hour. Anthropic rejects values outside the range at request time, so `172800` fails for being too large, just as `30` would fail for being too small.

The longest value the developer can choose is `86400`. Since that covers 24 hours, a two-day job outlasts any single token and needs more than one exchange over the weekend.